**Q: Someone told me the system-design skill in Anthropic's Engineering plugin asks for a written design doc with text-based diagrams, plus a note on what to reconsider later. Did they have that right?**

They did. The skill's output instructions tell Claude to produce clear, structured design documents. Those documents are to include diagrams, either drawn in ASCII characters or described in words, along with explicit assumptions and trade-off analysis.

The note about the future is a standing requirement. The instruction reads: "Always identify what you'd revisit as the system grows." Each design document should therefore point out what Claude would look at again as the system gets larger. These instructions are in engineering/skills/system-design/SKILL.md in the anthropics/knowledge-work-plugins repository.